Grace administers Claude for a design agency and often works from home. She has heard that admins can reach the network-restriction settings from anywhere, and she assumes her API scripts get the same pass.

The beta Get IP Allowlist endpoint (`GET /v1/organizations/ip_allowlist`, header `anthropic-beta: admin-ip-allowlist-2026-10-22`) shows the actual setting. When `enforcement` has `type: "enabled"`, it includes an `admin_access` object. This says where people who manage the list may open its settings page from, where that page is available. `type: "any_address"` allows any address, and `type: "listed_addresses_only"` requires a listed address.

```json
"enforcement": {
  "admin_access": {
    "type": "any_address"
  },
  "type": "enabled"
}
```

Her assumption about scripts is wrong: `admin_access` does not exempt API keys. Even with `any_address`, Grace's API requests from an unlisted address return `403` while the list is enforced and holds a range.